Before a colleague tries out a contract question tool, a systems administrator at a clinic network wants to understand what process will be running on the laptop and whether it talks to the internet. For the Contract Reasoning skill in Anthropic's Claude for Healthcare plugin, the engine is a local MCP server that ships with the plugin, at `servers/documents/src/index.mjs`. It runs on the user's machine, owns the database and the document extraction, and handles all reads and writes through its typed tools. The server makes no network calls of its own. There is one caveat for the administrator's notes: liteparse, the optional extractor that performs OCR (reading text from scanned pages), downloads a tesseract language file the first time OCR is used.